Data that an AI assistant needs often sits in external systems: content repositories, business tools, databases and development environments. Reaching it requires a connection between the AI application and the tools and data sources already in use. The open standard that supplies this universal connection layer is the Model Context Protocol, abbreviated MCP, as Anthropic describes it in its guide "Skills explained."